# Incident Review: The Agent That Merged but Was Never Created

**Context.** A repository declares Claude API agents as Markdown files under `agents/`. After each merge, CI runs `ant apply` (`ant` CLI 1.30.0 or later), which creates or updates the resources and tracks them in the lockfile `claude-lock.json`.

**What happened.** The first version of the job ran plain `ant apply`. CI has no terminal, so the command printed its plan and stopped:

```text
cannot ask for confirmation without a terminal; re-run with --yes to apply, or --dry-run to see the plan only
```

An engineer added `--yes`, which applies without a confirmation prompt and is required wherever no terminal exists. Edits to existing agents then went through. Later, a pull request added `agents/triage.md`. It merged, but no agent appeared.

**Cause.** The job's command was `ant apply --yes` with no path. In that form, only files already tracked in `claude-lock.json` are reconciled. The new file was untracked, so it was skipped.

**Fixes.** The job on the default branch now names the project directory:

```bash
ant apply --yes .
```

Pull requests gained a preview step, so reviewers can see whether a new file shows up as a create:

```bash
ant apply --dry-run .
```

A dry run prints the plan and exits, applying nothing and leaving the lockfile unwritten.

**Limits of the fix.** The preview can't serve as a merge gate through its exit status. It is informational only and returns 0 even for a blocked plan, so someone has to read the output. Reviewers who want more detail add `--verbose` (or `-v`), which also lists unchanged resources and shows full field values in the plan.